A negotiated liability cap can essentially turn into uncapped liability if the contract also requires indemnification for "any breach", wording that is too broad for that reason. Other recurring indemnity problems are obligations that outlast termination with no end date, a missing right to control the defense of claims, and a one-sided IP infringement indemnity in a deal where both sides contribute IP. All four appear as common indemnification issues in `/review-contract`, the playbook-based contract review skill of Anthropic's legal plugin.